Beyond its plan APIs, Zoom's classic OAuth scope `billing:master` covers invoices and billing records, according to the Zoom plugin in Anthropic's knowledge-work-plugins repository. It is associated with getting and updating billing information, listing billing invoices, getting invoice details, downloading an invoice file (there is also a "(v2)" version of that download API) and listing upcoming renewal accounts. For sub accounts' billing invoice reports, it lists four APIs: generate, list, download and delete.